**Advice column: "Should I wait to cache my Claude tool definitions?"**

*A reader writes:* "My scheduling agent on the Claude API will handle heavy traffic, and its long tool list almost never changes. I heard that writing to the prompt cache costs extra, so I planned to postpone caching. I also hope caching will free up some context. Is either idea right?"

Neither one holds. On the first, the extra charge is real: cache writes carry a 25 percent markup over base input pricing. It pays back on the second request that hits the cache, though, and a high-volume agent reaches that request quickly. Turn on prompt caching for the tool definitions from the start.

Your tool list also has the right shape. Prompt caching suits definitions that are large but fixed. You cache them once, and the cached prefix (the stable opening portion of the request) is reused across thousands of requests.

On the second idea, caching lowers what you pay for those tokens on subsequent requests. The same number of tokens still occupies the context window.

To recover space, look at tool search, which works on the same material in a different way. It holds tool definitions outside the context window until Claude asks for them. Caching makes repeated definitions cheaper, and tool search means fewer of them are loaded. You can run both: tool search shrinks the set of definitions in context, and prompt caching amortizes the cost of the ones that remain.